The Claude Enterprise IP allowlist (beta) doesn't necessarily halt work that is already under way in a chat. If Claude is working on a task at the moment a user becomes blocked, the task can continue for up to 24 hours. From outside the organization's allowed IP ranges, the user can neither open that chat nor control it.